**`CLAUDE_CODE_MAX_CONTEXT_TOKENS`**

`CLAUDE_CODE_MAX_CONTEXT_TOKENS` is an environment variable that declares the context window, in tokens, that Claude Code should assume for a model ID. Set it in the environment that starts Claude Code:

```text
CLAUDE_CODE_MAX_CONTEXT_TOKENS=400000
```

It serves LLM gateways and other custom deployments where the assumed window differs from the model's real one. The variable behaves differently for three kinds of ID: unrecognized, unrecognized with `[1m]`, and recognized. For an unrecognized ID that doesn't start with `claude-` and has no `[1m]` suffix, it takes effect with no other setting.